Someone running concurrent Claude Code sessions, or wanting lower spending without a large loss of quality, is directed by Anthropic to the `high` effort level of Claude Opus 4.7, which balances intelligence against cost. Work that is tightly scoped or sensitive to cost or latency can go lower still. Capability on harder tasks falls there, yet Anthropic reported on April 16, 2026 that Opus 4.7 beats Opus 4.6 at a matching effort level, at times using fewer tokens. Those lower settings are `medium` and `low`.